# How to Build and Configure Your First Zoom Video SDK Windows Sample

The Zoom plugin for Claude, kept in the `partner-built/zoom-plugin` folder of the `anthropics/knowledge-work-plugins` repository, includes a reference guide to the official Zoom Video SDK sample applications for Windows. These steps follow that guide from an empty machine to a configured sample.

**Step 1: Install the prerequisites.** Three things are needed: Visual Studio 2019 or 2022, Windows SDK 10.0.19041.0 or later, and the Zoom Video SDK itself, which is downloaded from the Marketplace.

**Step 2: Pick a sample.** The guide recommends `VSDK_SkeletonDemo` first, because it shows the basic flow with minimal code for joining a session. After that, it suggests moving to `VSDK_getRawVideo` or `VSDK_getRawAudio`, whichever fits your needs.

**Step 3: Build it.**

1. Open the solution file (`.sln`).
2. Set the platform to x64.
3. Set the configuration to Release.
4. Build the solution with Ctrl+Shift+B.
5. Copy the SDK DLLs to the output directory.

The DLL copy is a separate step that comes after the build finishes.

**Step 4: Fill in the configuration.** Every sample uses a file named `config.json`, which has four fields:

```json
{
  "jwt": "your-jwt-token",
  "session_name": "test-session",
  "password": "",
  "user_name": "Bot"
}
```

The `jwt` field holds the JWT token, shown here as a placeholder to be replaced. The other three fields are `session_name`, `password` and `user_name`. In the guide's example the password is an empty string, the session is called `test-session`, and the user is named `Bot`.